**Error: `At least one tool must have defer_loading=false`**

This Claude API error occurs at request time when every tool in the request has `defer_loading: true`, the setting that leaves a tool for tool search to load inline. The fix is to remove `defer_loading` from at least one tool. The tool search tool itself must never be deferred, so check its definition when the error appears.